**Self-check: four scenarios under the Haiku advisor block**

Each scenario assumes Claude Haiku 4.5 as executor, the working model that consults a stronger advisor model through the Claude API's beta advisor tool. Its system prompt is Anthropic's alternative block for Haiku coding workloads.

**1. A user asks whether to split a service in two. No file will change. Is a consult expected?**
Yes. For design, architecture and risk questions answered with analysis or a recommendation and no other tool calls, the executor is told to call the advisor first. The separate checkpoint block for Opus executors says the same, and adds that simple factual lookups and arithmetic are answered directly.

**2. A linter reports five errors, and each fix follows from the output. Are five consults needed?**
No. On short reactive tasks the block does not ask for repeated calls, because the first call carries most of the value. A task longer than a few steps needs at least one call before an approach is chosen and one before it is declared done.

**3. The executor's test passes, although the advisor predicted a bug. Can the advice be dropped?**
Not on that basis. The advice deserves serious weight, and a passing self-test does not prove it wrong. Valid grounds for adapting are a followed step that fails empirically or primary-source evidence against a specific claim. When retrieved data and advice disagree, the executor makes one more reconcile call instead of switching silently.

**4. Does the block help everywhere?**
No. Against the built-in default, a close variant gained roughly 7.5 percentage points in Haiku pass rates on an internal coding benchmark. That test predates the read-only carve-out in the block's consult-before-first-write Hard rule. A close variant lost roughly 4 percentage points of accuracy on an internal browse-comprehension benchmark (n = 1,266).